**`DestroyAllVideoElement` and the Custom UI teardown order**

`pContainer->DestroyAllVideoElement()` removes every render slot from a video container, and it opens the four-step teardown that the partner-built Zoom plugin (anthropics/knowledge-work-plugins) describes for the end of a meeting in Custom UI mode of the Zoom Meeting SDK for Windows. Here `pMgr` is the Custom UI manager and `pContainer` is the rendering surface. The share render step applies only when a share render was created.

```cpp
pContainer->DestroyAllVideoElement();      // 1. remove all render slots
pMgr->DestroyVideoContainer(pContainer);   // 2. destroy the rendering surface
pMgr->DestroyShareRender(pShareRender);    // 3. share render, if created
DestroyCustomizedUIMgr(pMgr);              // 4. global cleanup
```